A failure reading "ANTHROPIC_API_KEY environment variable is required" in the end-to-end tests of the Claude Agent SDK for Python means that no Anthropic API key was supplied. The suite in the `e2e-tests/` directory needs a valid key and will fail, not skip, without one. The fix given in the directory's README is to export the key in the shell under the name `ANTHROPIC_API_KEY` before starting the tests:

```bash
export ANTHROPIC_API_KEY=sk-ant-...
```